**Glossary check: two names for one feature?**

*I'm writing onboarding notes for my team and planned to define "adaptive thinking (a.k.a. extended thinking)". Good?*

Please split that into two entries, because Claude has two separate modes.

*Adaptive thinking*: the model decides how much to think, and the developer steers it with the effort parameter. Claude Opus 5.5 works this way, with adaptive thinking always on.

*Extended thinking*: the manual mode on earlier Claude models, built around `budget_tokens`.

The dividing line is who is in control. In adaptive thinking the amount is model-decided and guided by effort, while in extended thinking it is set manually. A quick clue for your teammates: code that mentions `budget_tokens` was written for extended thinking on an earlier model.